**Choosing a starting point in AncestralFire**

AncestralFire, a genealogy and family history plugin in the Claude marketplace, accepts different starting material. The right choice depends on what a person already has.

*Only a name or two.* Someone who remembers a grandparent and has nothing written down can begin in the chat itself. The plugin's listing says that naming 1–2 grandparents is a free way to start and that no external accounts are needed for it.

*A GEDCOM file.* A person whose family tree is saved as a GEDCOM file can bring it in place of naming grandparents.

*A FamilySearch tree.* The listing names this as a further source and marks it optional.

The listing gives one set of setup instructions: press Add, then Connect, then open a new chat. There the user asks about a grandparent or puts the question "Who's in my family?"

Consider two cousins. One knows only their shared grandmother's name, so she adds the plugin, connects it, opens a fresh chat and asks about her. The other has a GEDCOM file and brings that. Both are headed toward what the listing describes as the plugin's aim, which is getting to know ancestors beyond names and dates, through their lives, the places connected to them, their stories and primary historical records.